A backend engineer writing her own signature check for incoming webhooks keeps finding an empty header where the docs said the signature would be. She is working from the Linear × Claude Managed Agents bridge in anthropics/claude-quickstarts, a small server that receives Anthropic's notice when an agent session goes idle and posts the reply to a Linear issue.

The bridge's setup guide, `skill.md`, explains the mismatch. The docs say `X-Webhook-Signature`, but the requests on the wire carry three headers from the Standard Webhooks spec:

```
Webhook-Signature
Webhook-Id
Webhook-Timestamp
```

Her hand-written check has to read those names. If she verifies with the SDK's `webhooks.unwrap()` instead, the SDK handles the difference for her. The header names matter only to someone who verifies signatures by hand.